Two TypeScript-style categories, "outgoing" and "incoming", sit empty on a whiteboard at a craft brewery, where a developer is designing the message layer for a batch-planning agent. He needs to know which kinds of message belong in each.

Claude Managed Agents, a beta feature using the header `managed-agents-2026-04-01`, communicates through events that travel both ways.

Outgoing, from the app to the agent:
- `user.*` events start a session and steer it as it goes. A brewer's request to plan next month's lagers is a `user.message`.
- `system.message` events append system-level context.

Incoming, from the session to the app:
- Session events, span events and agent events. Together they report what state the session is in and how far the agent has progressed. Examples are `session.status_idle` and `agent.message`.

His outgoing column therefore holds `user.*` and `system.message`, and his incoming column holds the other three groups.